**Writing down an undocumented process**

Some processes live only in one person's head and need to be formalized. In other cases it is unclear who owns what, which a RACI chart (responsible, accountable, consulted, informed) can clarify, or a handoff or audit calls for a standard operating procedure (SOP). The Operations plugin in the Claude marketplace addresses these cases with flowcharts, RACI, and SOPs through its `process-doc` skill.